**Claude Desktop on 3P in public sector and highly regulated environments**

Claude Desktop on third-party (3P), when it uses Google Cloud's Agent Platform or Amazon Bedrock, runs inference in your cloud tenant. It therefore operates inside whatever compliance boundary your provider and region give you. The desktop application also connects to Anthropic-operated hosts, and those connections can be turned off. Even with all of them off, some connections to Anthropic can remain for the standard installer's downloads, the Enterprise Admin Console, and optional features. Beyond that, your inference provider determines the deployment's compliance posture.